Each new tool in a wine-cellar tracker means more plumbing. The developer's own code repeats the request until Claude stops asking for tools, catches exceptions and reshapes them into results, and checks by hand that arguments have the right types. A bug in any of the three breaks bottle lookups.

Those chores match what the tool runner, an abstraction in the SDK for the Claude API, handles automatically:

1. **The agentic loop**, the repeated cycle of Claude requesting tools and receiving their results.
2. **Error wrapping** for tool calls that go wrong.
3. **Type safety** for the tools.

Adopting the tool runner lets the cellar app hand those three jobs to the SDK. A developer who keeps a manual loop has to parse `tool_use` blocks, format `tool_result` responses and flag errors with `is_error` in their own code.